An operations manager at a property management company is setting up agents for two departments. She wants one place to draft prompts, run the agents, see what each costs, and decide who has access. Her company uses Claude through Google Cloud, with Anthropic operating the service.

That arrangement, Claude Models on Google Cloud (Anthropic managed), gives customers access to the Claude Console. The Console is Anthropic's development environment for observing and managing agents with Claude. It includes tools to:

- write prompts and configure agents
- run them on hosted environments
- monitor usage and costs
- manage access and security per workspace

Each item on her list has a matching tool, and access and security are managed workspace by workspace. Anthropic described this Console access on October 22, 2026, when it announced that the Anthropic managed offering was generally available.